The measured search is what an unattended `/claude-api latency-optimize` run performs when the project has an eval and the user named a budget. An eval is the project's test of output quality, and it lets the run check quality while timing changes to the Claude API application. The search is cut to fit the budget. A small budget buys only directions with rough sizes, and the workflow says so to the user.